# Worked Example: `resource` Going Out, `iss` Coming Back

This example follows one authorization by a Model Context Protocol (MCP) client over an HTTP-based transport under specification version 2026-07-28. The MCP server is `https://mcp.example.com`. The authorization server, which issues access tokens, has the issuer `https://auth.example.com` in this illustration, and the client recorded that value from validated metadata before redirecting the browser.

**Authorization request.** MCP clients MUST implement RFC 8707 Resource Indicators, which specify the target resource of a token. The `resource` parameter has to identify the MCP server at which the token will be used, by its canonical URI. The request therefore carries:

```
&resource=https%3A%2F%2Fmcp.example.com
```

**Authorization response.** After the user authorizes, the browser returns to the client's callback with an authorization code. This authorization server follows the MCP recommendation (a SHOULD) to include the RFC 9207 Section 2 `iss` parameter in authorization responses, error responses among them:

```
&iss=https%3A%2F%2Fauth.example.com
```

Because it includes `iss`, the server MUST also set `authorization_response_iss_parameter_supported` to `true` in its metadata.

**Validation.** The client holds the code and does not send it anywhere yet. It MUST apply RFC 9207 Section 2.4 validation before transmitting the code to any token endpoint. The decoded `iss` is `https://auth.example.com`, which is identical to the recorded issuer, so the flow continues.

**Token request.** The client now exchanges the code, sending the PKCE `code_verifier` along with it. `resource` appears a second time, naming the same MCP server, since the parameter MUST be present in authorization requests and in token requests alike. The authorization server returns an access token, which the client uses for its MCP requests.